**Goal: the agent's code and its tool access both stay within our boundary. What combination gets us there, and is there a variant with no tunnel?**

Pair a self-hosted sandbox with an MCP tunnel. In Claude Managed Agents (beta), the self-hosted sandbox keeps execution on your infrastructure, and the MCP tunnel governs how Anthropic reaches MCP servers in your network. Using both is the setup for keeping execution and tool access inside your boundary.

The tunnel-free variant is to wrap the MCP server as custom tools and have your worker serve them. The worker is the process on your side that already runs the agent's tool calls. A self-hosted session isn't limited to private servers, either: it can use public MCP servers as well as tunneled ones.